Three tools appear under the "Tools" heading of the Claude Marketplace page at claude.com/marketplace/plugins/wolfram. In the order given, the first is WolframContext, the second is WolframLanguageEvaluator and the third is WolframAlpha. All three are provided by the Wolfram MCP Server, the product offered on that page under the tagline "Inject precise, real-time computation and knowledge".